The Anthropic C# SDK gives C# applications access to the Claude API and has two public homes. Its GitHub repository is https://github.com/anthropics/anthropic-sdk-csharp. Its NuGet package is named `Anthropic` and is listed at https://www.nuget.org/packages/Anthropic. The package is added to a .NET project with this command:

```bash
dotnet add package Anthropic
```